**Once I've spotted my project's big risks, does the adversity skill in Anthropic's Bio-Research plugin simply have me plan how to get things working again?**

It asks for more than that. Phase 2, Upgrade Opportunities, of the Adversity Response Planning skill applies to each failure mode rated high in likelihood or high in impact, and it poses two questions. The first is how you could fix the problem and also make the project better, so "Get it working" is explicitly not enough. The second is what skill you would develop by solving it. That skill may be computational (a new analysis method), technical (a challenging technique) or conceptual (reasoning through biological complexity).